`option.WithAPIKey`, `option.WithAuthToken`, `option.WithConfig`, `option.WithProfile` and `option.WithFederationTokenProvider` are the credential options of the Anthropic Go SDK v2, which uses Claude API version `2026-10-21`. Giving two of them to `anthropic.NewClient` is an error. `NewClient` has no error return, so the failure shows up on every request the client makes.

```go
// v2: every request from this client fails
client := anthropic.NewClient(
	option.WithAPIKey(apiKey),
	option.WithProfile("work"),
)
```